**Reaching outside tools and keeping context**

An agent built with the Claude Agent SDK may need a tool or data source that is external to it; that connection is made through the Model Context Protocol, or MCP. The same agent may need to carry context from one exchange to the next, and to be picked up again or branched at a later time. Maintaining context, resuming, and forking are what the SDK's sessions provide.